Diego, a data analyst, was working with Claude in a Slack thread whose reply footers named a Sonnet model. He sped the thread up to finish a report before a meeting, slowed it back down afterward, and then noticed that the footer now names an Opus model. He wonders whether a colleague changed something.

This is how fast mode works in Claude Tag. Fast mode gives a thread faster output at a higher cost per token, and members turn it on with `@Claude !fast` once an Owner has allowed it. When the thread is on a model other than Opus, such as Sonnet, `!fast` moves it to the newest Opus model among the models the organization allows. The thread stays on that Opus model after `!fast off`. To change models again, Diego can ask Claude in the thread to switch.